Transcript search is a feature that Claude Code, Anthropic's agentic coding tool for the terminal, added in version 2.1.83. It works inside transcript mode, which is opened with `Ctrl+O`. Once in that mode, pressing `/` starts a search, and the `n` and `N` keys step through the matches that the search finds.